**Can I rely on the daily email to see everything that was flagged?**

*I'd rather not open the console each morning. Does the risk detection email from self-hosted Claude Managed Agents list all flagged sessions?*

The email shows only part of what was flagged. Risk detection flags sessions at two levels, **High risk** and **Medium risk**. High risk sessions go in the email after a daily check, provided that email is set up. Medium risk sessions are flagged too, but no email is sent for them. Dismissed sessions aren't emailed either. A quiet inbox therefore doesn't mean that nothing was flagged, and you have to look at the results yourself to see Medium risk sessions.